`/legal-clinic:customize` is a skill in the legal-clinic plugin, which Anthropic publishes for law school clinics in its GitHub repository anthropics/claude-for-legal. The skill offers guided editing of the clinic profile, the saved configuration describing how a clinic works. A user can change a single item, such as a jurisdiction or supervision style, without re-running the whole cold-start interview (the plugin's initial setup) and without hand-editing YAML. The person running it is usually the supervising professor and sometimes a student.